The `_schema` sheet is the third sheet in the Excel workbook of the tabular-review skill, part of the corporate-legal plugin in anthropics/claude-for-legal. It lists the column definitions from `.review-schema.yaml`, one row per column, giving id, label, type, options and prompt. The skill's Excel Output Spec says this makes the file self-documenting, so a partner who opens it six months later can see exactly what was asked.